LMTY Skills is open source, as its Claude marketplace listing states. The plugin, found under the name `competitive-skills-by-lmty`, is a collection of AI skills for researching companies and markets, including competitor tracking and deal preparation. The listing gives the status in two words: "Open source."